**`String`, `Integer`, `Float` and `Anthropic::Boolean`**

These four names are the basic field types for `Anthropic::BaseModel`, the input schema class in the Anthropic Ruby SDK. `String` holds text and accepts optional validation such as `min_length: 3`. `Integer` holds whole numbers, and `Float` holds decimal numbers. `Anthropic::Boolean` holds true/false values and, unlike the other three, is written with the `Anthropic::` namespace.

```ruby
required :code, String, min_length: 3, doc: "Airport code (e.g., JFK)"
required :age, Integer, doc: "Age in years"
required :price, Float, doc: "Price in USD"
optional :flexible_dates, Anthropic::Boolean
```